Conversations in the Claude Messages API alternate between `user` turns and `assistant` turns. The caller supplies the prior turns in the `messages` parameter, and the model generates the next message. That generated message is never labeled as a user turn: the response's `role` field holds `"assistant"` every time, so code that handles a Message from `POST /v1/messages` has no other role value to branch on.